**Quick way to tell if my current Claude Code session is a background one?**

Run `/status` and find the `Session kind` row. It shows one of three values:

- `background job · attached`: a background session with a terminal attached.
- `background job · unattended`: a background session with no terminal attached.
- `interactive`: any other session.

The difference matters when you close the terminal. Background sessions, which appear in agent view (`claude agents`, research preview), keep working afterward. A session you started by running `claude` directly ends with its terminal unless you send it to the background.